**Q: I want our Go CI job to check a plugin marketplace. I figured I'd have to look up its marketplace ID and pass that to some validate method. Is that how it works?**

A: No marketplace ID argument is involved. The Anthropic Go SDK (anthropic-sdk-go) has two validation methods on `client.Organization.PluginMarketplaces`, and each takes only a context and a body. `ValidateArchive` uses `anthropic.OrganizationPluginMarketplaceValidateArchiveParams` and sends POST /v1/organizations/plugin_marketplaces/validate_archive. `ValidateRepository` uses `anthropic.OrganizationPluginMarketplaceValidateRepositoryParams` and sends POST /v1/organizations/plugin_marketplaces/validate_repository. Whichever you call, the result is `*anthropic.PluginMarketplaceValidationReport` and an `error`.

```go
// archive: anthropic.OrganizationPluginMarketplaceValidateArchiveParams
// repo:    anthropic.OrganizationPluginMarketplaceValidateRepositoryParams
report, err := client.Organization.PluginMarketplaces.ValidateArchive(ctx, archive)

report, err = client.Organization.PluginMarketplaces.ValidateRepository(ctx, repo)
```